An open-source maintainer has tried every listed fix for a problem with his coding assistant's usage reporting, and it still misbehaves. He wants to know where to turn next.

The "Getting Help" part of the troubleshooting guide in Anthropic's anthropics/claude-code-monitoring-guide repository covers Claude Code issues that its solutions don't resolve. He can run diagnostics:

```bash
claude /doctor
```

He can report a bug:

```bash
claude /bug
```

The guide also points to the official Claude Code Troubleshooting documentation at https://docs.anthropic.com/en/docs/claude-code/troubleshooting and the Claude Code GitHub Issues at https://github.com/anthropics/claude-code/issues.

Because his problem concerns telemetry, three more steps apply: review the logs of the OTEL (OpenTelemetry) collector, check Prometheus targets at http://localhost:9090/targets, and verify the organization's firewall rules.